A slow connection is no reason to skip the demo during small business onboarding. Once QuickBooks is connected, for example, Claude is meant to pull the last 30 days of cash flow with `cash-flow-snapshot`, display what it found, and only afterward begin asking about the business. This demo, called the prove-value step, sits between connecting a tool and the interview. The instruction, "The demo runs before the interview, every time, without exception," comes from the smb-onboard skill of Anthropic's Small Business plugin.